The stdio framing of the Model Context Protocol (MCP) is newline-delimited JSON-RPC over a byte stream, and only the stdio binding's process-lifecycle rules are specific to standard streams. For that reason, revision 2026-07-28 says a custom transport running over a reliable bidirectional byte stream, such as Unix domain sockets or TCP, SHOULD reuse the stdio framing rather than define a new one.